**Forty lines of type checks replaced by one match**

Nadia's TypeScript code for a newsroom's internal tool has grown a tangle of nested conditions, all to find one identifier buried in the messages that the Claude Agent SDK streams back. She needs it to continue a conversation with a helper agent.

The identifier is a subagent's ID. A subagent is a separate agent instance, and when it completes, the Agent tool result includes `agentId: <id>`. Turning the content into a string avoids traversing nested block types. Only messages of type `"assistant"` or `"user"` are searched:

```typescript
import { type SDKMessage } from "@anthropic-ai/claude-agent-sdk";

function extractAgentId(message: SDKMessage): string | undefined {
  if (message.type !== "assistant" && message.type !== "user") return undefined;
  const content = JSON.stringify(message.message.content);
  const match = content.match(/agentId:\s*([\w-]+)/);
  return match?.[1];
}
```

She should use a custom agent or `general-purpose`, because the built-in `Explore` and `Plan` agents can omit the ID.